Signals and recommendations each have their own family of tools in the Lusha plugin for Claude. Contact signals use `signals_contacts_get`, `signals_contacts_search` and `signals_contact_filters`, while company signals use `signals_companies_get`, `signals_companies_search` and `signals_company_filters`. Recommendations come as `recommendations_companies` with `recommendations_companies_filters`, and `recommendations_contacts` with `recommendations_contacts_filters`. Lusha's tool list in the Claude marketplace also contains `website_visits_search`, `account_usage` and `purchase_options`.